Ingrid leads analytics at a bike-share company and keeps a shared document titled "queries we trust" so that colleagues stop reinventing the ridership numbers. She wants an official way to mark queries as trusted.

Claude Data offers certified queries, and the Compliance API shows whether they are available. The boolean `claude_data_certified_queries_enabled`, returned by `GET /v1/compliance/organizations/{organization_id}/settings`, matches the admin setting "Certified queries", under "Data". It reports whether the organization can certify Claude Data queries and artifacts as trusted. A true value is not enough to begin: an admin must also choose a plugin to store the queries before they can be certified. Ingrid should also know that turning the setting off does not hide what is stored. Claude can read the stored queries wherever that plugin is installed, even when the setting is false.